Elliot drilled eight predicted questions the night before Torts and felt ready. In class, the professor opened with something that was not on his list. Afterward he asks whether the practice session failed him.

The `cold-call-prep` skill in the Law Student plugin of Anthropic's claude-for-legal repository names this limit itself. First on its list of things it does not do is "Be the professor." The skill states: "The actual cold-call can go anywhere. This skill predicts patterns; professors surprise." What it has Claude do is predict 6-10 likely questions across Facts, Holding, Reasoning, Application and Policy, on the premise that professors cold-call in recurring patterns. Those are predictions of question patterns, and the skill does not claim to stand in for the person who will be asking.